**Remove**

**Remove** takes a connector, the link between Claude and an outside app or service, off your Claude account. It is in the three-dot menu on the connector's page, which you open by selecting the connector at claude.ai/customize/connectors/yours. Removal for a whole organization happens elsewhere: on Team and Enterprise plans, an Owner removes a connector for the organization from **Organization settings > Connectors**.